**Looking for the "cuteness" column**

Kofi designs greeting cards and has been reading about how language models like Claude represent words as long rows of numbers. He imagines a spreadsheet with headers and asks which column measures how cute something is.

No such header exists. Each row is an embedding, the multi-dimensional score a model gives a token (a chunk of text with a numerical ID). In an LLM its dimensions aren't labeled, and one dimension may capture something for which there is no good human word. Cuteness is in there somewhere, but no axis is explicitly named "cuteness". The model invents or discovers the dimensions during training, and decoding what they mean is one focus of interpretability research.

To build intuition, Kofi can ask Claude for an interactive visualization that places a couple of dozen everyday words in a small embedding space and shows each word's nearest neighbours.